**Troubleshooting List Slack Channels (Claude Tag, beta)**

These entries cover `GET /v1/organizations/claude_tag/slack_channels` in the Claude API's beta Claude Tag organization API.

**The response is 404.** Check how the organization owns the Slack workspace. A workspace owned only through a Slack Enterprise Grid returns 404 until it is set up.

**The response is 403.** Read `error.details.error_code` in the response body. Four codes are documented for this endpoint, all with status 403:

- `api_key_scope_missing`
- `claude_tag_writes_not_enabled`
- `compliance_configuration_restricted`
- `organization_level_scoped_api_key_required`

The general HTTP errors that any method can return are possible as well.

**The response is 503 and the request had `include_inherited=true`.** That parameter asks for the settings that apply in each channel once the levels above it are considered, with `sources` naming the level behind each value. When a settings level could not be read, the request fails with 503 rather than resolve against it.

**A single-channel lookup returns an empty `data` array.** Sending `slack_channel_id` along with `slack_workspace_id` returns that one channel, or nothing when the channel is not set up. Confirm also that the right identifier was sent: the parameter takes Slack's identifier for a channel of that workspace, the value found in a channel object's `slack.channel_id` (for example `C0456EFGH`). The channel object's own `id` is something else.

**Changing `limit` or `page` makes no difference.** See whether the request includes `slack_channel_id`. Both pagination parameters are ignored in a single-channel lookup.